**Two Ways to Put Gamma in a Workflow: The Gamma API and the Gamma Connector**

Gamma, an AI content creation platform offered through the Claude Marketplace, can be brought into a team's workflows by two routes. They differ in where the request for content comes from.

| | Gamma API | Gamma connector |
|---|---|---|
| How content is made | It is generated programmatically. | It is created directly from Claude. |
| Where the request starts | A program calls for the content. | A person asks for it while working in Claude. |

The Gamma API is the route for generating content from software. The Gamma connector is the route for people already working in Claude, and the Claude Marketplace listing presents the benefit as being able to "research, analyze, and design without switching tools."

That second route reflects the fact that Gamma is connected natively to Claude. The listing says the native connection lets teams "go from conversation to a client-ready deck in one motion," meaning that the discussion of a subject and the finished presentation belong to a single flow of work.

Decks are only one kind of thing Gamma makes. In the same platform, users can build websites, one-pagers, proposals, reports and social content. A team comparing the two routes is therefore looking at a product whose range extends beyond slides to web pages and written documents.